**Our billing script parses the `description` string from the old cost report. What's the equivalent on `/v1/organizations/analytics/cost`?**

There's no `description` field in the Usage and Cost Analytics API (beta), and no `group_by[]=description` either. Group by structured dimensions instead, choosing any of `model`, `cost_type`, `token_type`, `context_window`, `service_tier`, `inference_geo`, and `speed`. All seven fit in one request, as in this Python example:

```python
import anthropic

client = anthropic.Anthropic()

rows = client.beta.organization.analytics.cost.list(
    starting_at="2026-09-01T00:00:00Z",
    ending_at="2026-10-01T00:00:00Z",
    group_by=[
        "model",
        "cost_type",
        "token_type",
        "context_window",
        "service_tier",
        "inference_geo",
        "speed",
    ],
)
```

Each value then arrives as its own field in the row's `group` object, so the script can drop the string parsing it did against the legacy Usage and Cost API.